**Troubleshooting guides in the zoom-cobrowse-sdk skill**

The `zoom-cobrowse-sdk` skill in the partner-built Zoom plugin for Claude (GitHub repository anthropics/knowledge-work-plugins) has troubleshooting guides for the Zoom Cobrowse SDK. `troubleshooting/common-issues.md` gives quick fixes for five frequent problems: the SDK not loading, token generation failing, the agent being unable to connect, fields not being masked, and the session not reconnecting after a refresh. `troubleshooting/cors-csp.md` deals with cross-origin and Content Security Policy setup, including `Access-Control-Allow-Origin` headers, `Content-Security-Policy` headers, and handling of cross-origin and same-origin iframes.